The Benchling connector for Claude, which brings Benchling's scientific AI into Claude, has one prerequisite stated in its Claude marketplace listing. AI Chat must be enabled in the user's Benchling account before the connector can be used. That requirement concerns the Benchling account the user holds.